Hana's deployment plugin for Claude Code relies on `secrets-vault`, another plugin that comes from a git-backed source. She wants her users to get small fixes to it, but she has tested only the 2.1 line and doesn't want anyone jumping ahead before she has checked the next one.

A version constraint on the dependency does this. In the `dependencies` array of `.claude-plugin/plugin.json` she writes:

```json
{ "name": "secrets-vault", "version": "~2.1.0" }
```

For a dependency from a git-backed source, users who have her plugin installed keep receiving `2.1.x` patches and never move to `2.2`. The constraint resolves against git tags, so she should check that the maintainer of `secrets-vault` tags releases. To upgrade on her own schedule, Hana tests against a newer release and then publishes a new version of her plugin with a wider constraint.